**Questions about how responses stop, after versions 2.23.0 and 2.24.0 of Anthropic's `ant` CLI**

*My response stopped at a limit. Can it continue?*
Support for this arrived in version 2.24.0 (2026-12-22). Resumption is a beta feature: send the `resumption-2026-10-08` beta and enable `resumption`, and a response that stopped at a limit can be continued.

*Can I control how long the server spends on a request?*
Yes. The same release added server timeouts, and `server_timeout_minutes` sets how long the server works on a request.

*Is there a new stop reason to handle?*
A stop reason is the value that says why a response ended. Version 2.23.0 (2026-12-21) added `schema_enforcement_failed`, so code that branches on a fixed list of stop reasons should account for it.

*Why does my refusal handling need to change?*
In the beta types, 2.24.0 made `stop_details` a union, which is a value that may take one of several types. Code can no longer assume that it describes a refusal. Check the type first, and read a refusal's fields only once the type confirms it.

*Which models came with these releases?*
Version 2.23.0 added `claude-opus-5-6` and `claude-sonnet-5-6`.

*What else did 2.23.0 add to the API surface?*
It added thinking titles as a beta feature, plus support for Academy enrollments.

*What order should I make the changes in?*
Add the type check on `stop_details` when you move to the 2.24.0 beta types, since that change affects existing beta code. Resumption is opt-in through its beta value and can follow later.